**Excluding `claude-button` from a site's own rules**

Besides styling the Claude button, the `claude-button` class serves as the marker that a site's CSS should skip. A rule in the site's style sheet, such as one for `.nav a`, can override the button's styles and pull it away from the required colors and sizes. Writing that rule to pass over elements with the class preserves the design. One way in standard CSS:

```css
.nav a:not(.claude-button) {
  /* navigation link styles */
}
```

This applies to the sign-in and Linked billing buttons in Claude Platform OAuth, which is in beta and subject to change.